A nonprofit's developer ran a cleanup job against a large project in Claude Enterprise, and the last request timed out. She needs to know whether the project, which is in the new projects experience, was actually removed.

Had the Compliance API's Delete project call returned 200, the project would be gone with no further check. Since it did not, she calls Get project details, using a key that has the read scope (`read:compliance_user_data`) and covers the project's organization. The answer reads as follows:

- **The project comes back:** it is not deleted yet.
- **404, when a read such as List projects returned the project just before the delete:** it is usually gone.
- **403, or any other 404:** the response does not settle the question.

Because a 404 is informative only after an earlier successful read, her job should read the project immediately before deleting it.